**Q: I put `"axScreenReader": true` in my laptop's settings, but when I SSH into my dev server and run Claude Code there, I still get the visual interface. What did I miss?**

The configuration belongs on the machine where Claude Code runs, and over SSH that is the remote server. Set either the environment variable or the setting there. On the remote machine, in Bash or Zsh:

```bash
export CLAUDE_AX_SCREEN_READER=1
```

Add that line to the remote shell profile to keep it for future shells. Alternatively, add `"axScreenReader": true` to your user settings file on the server. Either one turns on screen reader mode, which prints plain, labeled lines that your screen reader reads in order.